Every morning a freelance developer restarts the MCP Inspector and finds that the OAuth client secret he typed the day before is gone. He has taken to keeping it on his clipboard manager.

The web client tells him why at the spot where he types the secret. A footer at the bottom of **Server Settings**, **Client Settings** and the **Add / Edit / Clone server** dialogs names the secret store in use, the place where OAuth client secrets and stdio `env:` values are kept. The footer turns into a warning when secrets are:

- memory-only, and so lost on restart
- in an unencrypted file
- in a file with loose permissions
- in a file that can't be read

His symptom matches the first case, and opening any of those dialogs shows whether that warning is displayed.